**Which Claude Desktop setting declares the type of credential used for inference, and what values did it launch with?**

The managed configuration key is `inferenceCredentialKind`, an enum for the credential kind. Claude Desktop v1.8555.0 (2026-05-21) added it and listed four values: `static`, `helper-script`, `interactive` and `vendor-profile`. Note the hyphens in `helper-script` and `vendor-profile`.

MDM deployments by plist or registry use the full name `inferenceCredentialKind`. In JSON, for local-file or bootstrap remote configuration, the field is just `kind` under `inference.credential`, as in this example that selects `helper-script`:

```json
{
  "inference": {
    "credential": {
      "kind": "helper-script"
    }
  }
}
```